**The Redlining Sequence in the Resume-Generator Demo's docx Skill: A Timeline**

The anthropics/claude-agent-sdk-demos repository contains a resume-generator demo, and that demo ships a skill named docx that instructs Claude on handling Word files. Its redlining workflow, which records edits as tracked changes, runs in six steps.

**Step 1: get a markdown representation.** Claude converts the document with pandoc, keeping existing tracked changes in the output:

```bash
pandoc --track-changes=all path-to-file.docx -o current.md
```

**Step 2: identify and group changes.** Claude reviews the document, identifies all the edits needed and sorts them into logical batches.

**Step 3: read the documentation and unpack.** Reading `ooxml.md`, roughly 600 lines, is mandatory from start to finish, and setting a range limit on that read is forbidden. Its "Document Library" and "Tracked Change Patterns" sections deserve special attention. A .docx file is essentially a ZIP archive of XML files, so Claude then unpacks it:

```bash
python ooxml/scripts/unpack.py <file.docx> <dir>
```

The unpack script suggests an RSID, an identifier to use for the tracked changes, and Claude copies it for the editing scripts in the next step.

**Step 4: implement changes in batches.** Related edits go together in one script.

**Step 5: pack the document.** Once every batch is complete, the unpacked directory is turned back into a Word file:

```bash
python ooxml/scripts/pack.py unpacked reviewed-document.docx
```

**Step 6: final verification.** The workflow ends with a comprehensive check of the complete document.